**Quickest way to open Claude's settings for one Slack channel?**

With Claude Tag there are two routes. Find any reply Claude has posted in that channel and click **Configure** in the footer at the end of it. The link opens a page on claude.ai dedicated to that channel. If no reply is handy, send this message in the channel:

```
@Claude !configure
```

Claude answers with a link to the same page. Don't look for the link in a direct message, though: Claude's replies in DMs carry no Configure link.